One backend serving three versions of an app, for the web, for iOS and for Android, is the arrangement described for apps that Claude can help build through a marketplace plugin. The mobile apps and the web app do not each get their own backend; they share the same one. The platform that works this way, according to its Claude marketplace listing, is Bubble.